`AnthropicVertex` is the Python client for Claude Models on Google Cloud (Google managed). When migrating from Claude Models on Google Cloud (Anthropic managed), it replaces this code:

```python
from anthropic import AnthropicGoogleCloud

client = AnthropicGoogleCloud()
```

The replacement receives your project ID and a region, here the global endpoint:

```python
from anthropic import AnthropicVertex

client = AnthropicVertex(project_id="MY_PROJECT_ID", region="global")
```

Messages API calls made with the client stay as they are, except for model IDs and unsupported features. A cURL request changes more, needing a new URL, new headers, and a new body.